**We rotate GitHub tokens. Can I swap the one on a repo that's already mounted in a Claude Managed Agents session (Ruby)?**

Yes. A mounted repository is a session resource with its own ID, so look that ID up and then update the resource. Both methods are in the Ruby SDK's beta namespace:

```ruby
listed = client.beta.sessions.resources.list(session.id)
repo_resource_id = listed.data.first.id

client.beta.sessions.resources.update(
  repo_resource_id,
  session_id: session.id,
  authorization_token: "ghp_your_new_github_token"
)
```

Watch the argument positions. `list` takes the session ID positionally, whereas `update` takes the resource ID positionally and the session ID as the `session_id:` keyword. The shortcut `listed.data.first.id` picks the first resource returned, so on a session with several resources, select the entry for the repository whose `authorization_token` you want to replace.